# `oncall-init` and `incident-init` compared

Two skills in the claude-tag-oncall plugin for @Claude in Slack prepare a channel for oncall work. Both deal with the oncall memory, the one shared set of notes that every channel reuses, but one writes it and the other loads it.

| | `oncall-init` | `incident-init` |
|---|---|---|
| Where it runs | A team's oncall / monitoring channel | An incident or alerts channel |
| How it starts | A person asks | Automatically, on Claude's first contact |
| What it does | Writes the team's section of the memory | Loads the existing memory |
| Example prompt | "@Claude set up oncall" | "@Claude load the oncall setup here" |

A monitoring channel is a team's standing home for its alerts, and each team runs `oncall-init` from its own. "@Claude get ready for incidents" is another way to ask. The separate runs accumulate in one memory. That channel should be public, because the memory is read-only from a private channel and setup asks the person to move.

For `incident-init`, first contact means that Claude was invited, was @-mentioned for the first time, or the channel was just created. Incident channels receive the memory this way, so setup is not run again for them.

Neither of these skills is the one that answers questions about the alert feed. That work belongs to `incident-investigate`, which takes prompts such as "@Claude which of these alerts matter?", "@Claude did we miss anything overnight?" and "@Claude is this channel too noisy?". The same skill handles reports of customer problems, for example "@Claude support escalated this ticket <link> — what went wrong?".